Processing protected health information (PHI) through the Claude API has two prerequisites: a signed Business Associate Agreement (BAA) and an organization that is HIPAA-enabled. Eligible organizations can complete both steps in the Claude Console, although processing PHI through the Console interface itself is not covered. Once they are in place, supported API features can handle PHI. Anthropic calls this arrangement HIPAA readiness.